**Session tool runner: an SDK executor for custom tool calls**

The session tool runner ships in the Python, TypeScript and Go SDKs and runs Claude Managed Agents custom tool calls on your behalf. Denied calls and closed calls are skipped. Calls from subagents are served. The runner reconnects, and it retries its sends. Allowing or denying each `ask` remains the job of your own event loop. Use the latest SDK before putting `auto` or `always_ask` on a tool it serves.